The Claude Academy course "Building with the Claude API" contains 8 quizzes. Seven of them close a topical section: accessing Claude with the API, prompt evaluation, prompt engineering techniques, tool use, features of Claude, Model Context Protocol, and agents and workflows. The eighth and last quiz is the Final Assessment. After the Final Assessment, the course outline lists a completion badge.